`"cache_control": {"type": "ephemeral"}` goes on the last shared block when many Claude API requests begin with the same large preamble and differ only in the closing question. The preamble may be few-shot examples, retrieved documents or instructions. Splitting the user message into two text blocks creates the boundary, and the question block carries no marker because it changes every time.

```json
"messages": [{"role": "user", "content": [
  {"type": "text", "text": "<shared context>", "cache_control": {"type": "ephemeral"}},
  {"type": "text", "text": "<varying question>"}
]}]
```